An IT administrator at a mid-sized firm is tired of wiring each work app into an AI tool one at a time, and he wonders whether one connection could reach several of them. Zapier's setup with Claude Cowork points to a way. Joe Stych, the company's Head of Product Marketing, said in Anthropic's customer Q&A that his team primarily used the Zapier MCP server, which he described as client-agnostic and able to define custom tools. His reason was reach: Zapier can connect to services like Slack, Glean, Drive and Jira, along with thousands of other tools integrated into it. According to Stych, the Zapier MCP therefore gave them "one tool that lets us pass through to other services," a single entry point that leads on to the rest.